An interior design studio's app has an agent prepare furniture schedules from a floor-plan file mounted into the session. The developer currently copies the schedule out of the agent's chat replies with regular expressions.

Claude Managed Agents offers a proper route for deliverables. The agent saves its work in `/mnt/session/outputs/`, and the Python SDK then lists the session's files with `client.beta.files.list`, given the session's ID in `scope_id` and the beta name `managed-agents-2026-04-01` in `betas`. One detail matters here: `files.data` also contains the inputs that were mounted, in this case the floor plan. The `downloadable` field separates them, so code should fetch only the entries where it is true.

```python
files = client.beta.files.list(
    scope_id=session.id,
    betas=["managed-agents-2026-04-01"],
)
outputs = [f for f in files.data if f.downloadable]
```

An empty list just after `session.status_idle` deserves a retry or two.